JAKALA, a data and AI company headquartered in Milan, accesses Claude through Amazon Bedrock, Google Cloud Agent Platform, or the Claude Platform API, whichever matches a client's infrastructure. Marco Di Dio Roccazzella, Global Managing Director of its Data and AI Business Line, said most of its enterprise clients have already settled their AI procurement, security review, and data-governance frameworks around AWS or GCP. "Going through Bedrock or Google's Agent Platform meant we inherited those controls," he said. "In regulated verticals, this collapsed a process that historically took months into weeks."